Permissions, engagement, contacts and lists of Spaces in Dropbox DocSend each have named tools that Claude can use. Permissions are addressed by `list_space_permissions` and `set_space_permission_visibility`. Events and visits have `list_space_events` and `list_visits`, contacts have `search_contacts`, and Spaces are listed with `list_spaces`. The Claude marketplace listing that supplies these tools is the DocSend connector.